Grace runs projects at a small agency that is redesigning a museum's website. Still ahead are talking to visitors, checking that the pages work for people with disabilities and passing the final designs to developers.

Anthropic's Design plugin, in the knowledge-work-plugins repository, has a skill for each stage. Skills are domain knowledge that Claude uses automatically when relevant.

For the visitor conversations, `user-research` plans, conducts and synthesizes user research such as interviews, surveys and usability testing. For the accessibility check, `accessibility-review` audits both designs and code for WCAG 2.1 AA compliance. At the final stage, `design-handoff` creates comprehensive developer handoff documentation from designs. Grace's agency can use all three without connecting any outside tools.